**The five-project limit on free Claude accounts**

Five is the largest number of projects that a free Claude user can create. Someone on a free account who wants Claude to use the same uploaded documents across several chats doesn't need a paid plan to do so, because the feature built for this, projects, is open to every user. That person should plan around the ceiling: with five projects made, the free maximum has been reached.